A coding agent moved to server-held conversations, and its requests shrank. Its developer assumed repeated context would now be cached as well, but nothing is.

Message threads, the Claude Messages API beta behind the header `message-threads-2026-08-12`, do no caching on their own and don't change pricing. Prompt caching is still the developer's choice. To cache every turn, put a top-level `cache_control` on each request, both the create request and all continue requests. The API applies it to the last cacheable block of that request's `messages`.

The top-level `cache_control` is one of the thread's fixed fields, and a request that changes a fixed field returns a 400 `thread_fingerprint_mismatch`. An agent that began without it should start a new thread that sends it from the first request.